**Store precedence when both copies were edited**

The store's version takes precedence when one memory was changed in a `read_write` memory store and also in a Claude Managed Agents self-hosted sandbox (beta) since the previous sync. At its next sync, the worker overwrites the local file with what the store holds. The agent's edit is lost. The earlier `write` or `edit` call succeeded because those tools change only the local copy, so its success says nothing about whether the edit was uploaded. A warning in the worker's log is the only trace.